**The example runner unit under the egress rule**

The example runner unit is how you start a Claude Code self-hosted runner on a Linux VM that has the nftables egress rule for the self-hosted Agent Proxy (public beta). Three groups of lines in it must stay: `RestrictAddressFamilies`, the `SystemCall*` lines, and `TemporaryFileSystem=/run:ro`. The last of these, along with `PrivateTmp=yes`, hides the host's Unix sockets under `/run` and `/tmp` from the runner's user.